**SEP-2484 has a checklist mentioning `MAINTAINERS.md` and a draft version tag. Does every new MCP SEP have to satisfy that list?**

No, that list applied only to SEP-2484 itself. The Model Context Protocol process proposal, created on 2026-03-27, named conformance-repository work that had to be complete before it could be marked `Final`:

- the structured traceability file format (`sep-NNNN.yaml`) and its schema
- the scenario scaffolding tool
- conformance harness support for a draft spec-version tag as a negotiable protocol version
- a published `MAINTAINERS.md`, with the conformance repository listed in MCP governance documentation

These items were SEP-2484's own reference implementation checklist, not ongoing process requirements. The recurring rule for Standards Track SEPs that change observable protocol behavior is a merged conformance scenario with a complete traceability file.